**Claude Cowork outside the investment team at Airtree**

Airtree is a venture capital firm that backs founders in Australia and New Zealand. It rolled out Claude Cowork, which gives Claude access to local files and lets it complete tasks autonomously for non-technical knowledge work, across its teams. In an interview with Anthropic, Partner Jackie Vullinghs said staff self-organize around building new workflows, and gave two examples from the people and marketing functions.

The first concerns performance reviews. Airtree tracks goals, metrics and one-on-ones in Notion alongside its performance framework. The Head of People wrote a detailed prompt that helps staff write their self-reviews, and Cowork triangulates the Notion context to form a view of performance, wins and areas for improvement, calibrated to the firm's frameworks and goals. Vullinghs summed up the effect: "we spend more time on reflection and better feedback conversations, not on the writing itself."

The second concerns media preparation. The Head of Marketing and Comms started from a dense media briefing document and used Cowork to turn it into an interactive quiz app for spokesperson interview preparation. The app pulled out key messages, insights and data points, prompting the spokesperson to think through responses instead of passively reading a brief.

Notion, the basis of the self-review workflow, is one of nine tools that Vullinghs listed as connected to Cowork. The others are Slack, Google Drive, Affinity, Gmail, Granola, Harmonic, Canva and Webflow, and together they cover most of what the team relies on day to day. By Vullinghs's account, the biggest wins came from making it easy to surface information that had been siloed across those systems.